A startup founder named Omar has 20 employees and expects to hire. One payroll vendor charges a flat rate, another charges per employee, and today's prices tell him little about next year's. Claude can extract the data from the vendor proposals he uploaded and build a financial model that projects future costs as the business scales. In the chat where the proposals were compared, Omar asks at what team size the flat rate becomes cheaper than the per-employee model. That size is the breakeven point. He adds wording from Claude Academy's example: "Show me the breakeven point and create a chart showing total cost as we scale from 20 to 50 employees." He can change the range to match his hiring plan.